**How does the sample PR review slash command in plugin-dev get the pull request data in?**

It runs GitHub `gh` commands inline. The example sequential workflow command in the `advanced-workflows.md` reference of the command-development skill (plugin-dev plugin, Anthropic's `claude-plugins-official` repository) takes a PR number as its argument, which the command body reads as `$1`. Its frontmatter sets `argument-hint: [pr-number]` and `allowed-tools: Bash(gh:*), Read, Grep`. Three inline Bash executions, written with the exclamation-mark-and-backtick syntax, supply the PR details, the changed file names and the check status. An excerpt:

```markdown
---
description: Complete PR review workflow
argument-hint: [pr-number]
allowed-tools: Bash(gh:*), Read, Grep
---

## Step 1: Fetch PR Details
!`gh pr view $1 --json title,body,author,files`

## Step 2: Review Files
Files changed: !`gh pr diff $1 --name-only`

## Step 3: Run Checks
Test status: !`gh pr checks $1`
```